**If I pick nobody as a key administrator when creating the KMS key for Claude, won't we lock ourselves out of our own key?**

You won't, because the key policy covers administration. The policy for a Claude customer-managed encryption key (CMEK) in AWS KMS opens with this statement:

```json
{
  "Sid": "AccountRootAdmin",
  "Effect": "Allow",
  "Principal": {
    "AWS": "arn:aws:iam::<AWS_ACCOUNT_ID>:root"
  },
  "Action": "kms:*",
  "Resource": "*"
}
```

With `<AWS_ACCOUNT_ID>` set to your own AWS account ID, `AccountRootAdmin` gives your account full admin control over the key. That is why the **Define key administrative permissions** step of the Create key wizard stays empty: select no administrators and click **Next**. The statement goes in later, at **Edit key policy**, where you replace the whole policy with the CMEK one.